`claude.googleapis.com`, `roles/claude.user` and `roles/claude.admin` are the names to check when the first API call to Claude Models on Google Cloud (Anthropic managed) returns a permission error. The service `claude.googleapis.com` must be enabled on the project you're calling. The caller must hold one of the two IAM roles, `roles/claude.user` or `roles/claude.admin`, on that same project. A new grant or a newly enabled service can take a moment to apply.